**Where to look when Claude Desktop can't reach a server**

A data scientist named Tomás can't get Claude Desktop to connect to his lab's compute server, and he asks his administrator where to start looking.

For connection errors in a Claude Desktop SSH remote session, three things can each stop the connection:

1. **The organization's allowlist.** The `sshHostAllowlist` setting must permit the host and its jump hosts.
2. **The host's key.** Verification fails when the key has changed, or when it isn't in the device's `~/.ssh/known_hosts` and wasn't trusted in the app.
3. **The device's SSH client.** Some hosts need the device's OpenSSH client instead of the app's built-in client.

Any one of these is enough to block the session. The title of the error card that Tomás sees, or the text under **View details**, is what the administrator looks up to find the cause and the fix.